**Adding interactivity, then tuning it by hand**

To give a web page motion and interactivity, a user can ask Claude to add them and afterward refine the outcome on a visual timeline. The job is split in two: the agent adds the motion, and the person does the fine-tuning. This workflow is offered by the Webflow plugin for Claude, which connects Claude to the Webflow website platform and appears on the Claude marketplace.